The Agent Proxy is the component that adds the Gong credential to Claude's requests when the Claude Tag Gong connector is in use. It injects the credential at the network boundary, which lies outside the sandbox. For Gong, that credential is the HTTP Basic pair an admin saved in the connect form: the access key and the access key secret.